**Writing usage and cost integrations that tolerate change**

A production reporting job should not break because a response holds a value that its author never saw. Graceful handling of unknown values is always needed in code that consumes Claude API usage and cost data, since the names of fields and the set of options can evolve while Anthropic's Usage & Cost Admin API matures.